**Just generated guidelines with Brand Voice. They have to be loaded from the saved file before I can write content with them, right?**

They don't. According to the guideline-generation skill in Tribe AI's Brand Voice plugin, newly generated guidelines are already present in the conversation where they were created. That lets `/brand-voice:enforce-voice`, the plugin's command for creating content with your guidelines, use them immediately without loading the file. The saved copy at `.claude/brand-voice-guidelines.md` in your working folder is what the command finds automatically in future sessions.